Leo writes a Model Context Protocol (MCP) client for an architecture firm and wants a slow tool call to return a handle he can check later. MCP Tasks provide that, and the persistent workflow example in proposal SEP-2322 (created 2026-02-03) shows how one starts. The client adds a `task` object to the `tools/call` params:

```json
{
  "jsonrpc": "2.0",
  "id": 1,
  "method": "tools/call",
  "params": {
    "name": "echo",
    "task": { "ttl": 60000 }
  }
}
```

The server's reply places a `task` object inside `result`. It contains `taskId`, `status` set to `"working"`, `statusMessage`, `createdAt`, `lastUpdatedAt`, `ttl` and `pollInterval`. In the example, `ttl` is 60000 and `pollInterval` is 100. Leo keeps the `taskId`, because later calls such as `tasks/get` use it to identify the task.

SEP-2322 is a Final, historical record, and the current MCP specification overrides it where the protocol has changed.